The pairing of `idle` status with `requires_action` in Claude Managed Agents (beta) marks a session in which no thread is working and one is waiting on the client. During that state a `user.message` gets a 400 response. The client first answers the waiting tool calls, including those from dynamic workflow run threads, and then sends its message. Async tools are the exception: with them, the message is usually accepted.